Scripts for a long-running TV drama are checked for continuity errors by a tool on an Opus 4 model. Its developer slices each season into small chunks, assuming that very long prompts carry a surcharge, and the writers find the resulting notes stiff.

Claude Opus 4.8 addresses both complaints. Its 1M context window comes at standard API pricing with no long-context premium, so scripts can be sent together up to that limit. It is the most capable model in the Opus 4 series and writes more clearly and warmly. The ID is `claude-opus-4-8`.

Like the older Claude Opus 4.7, it is highly autonomous and strong on long-horizon agentic work, knowledge work and memory, which helps in tracking characters across episodes. Claude Opus 4.7 also has 1M context and is strong on vision. Outside the 4 series, Claude Opus 5.6 is the current Opus.